**Q: Zoom Phone Smart Embed iframe is on the page, event listener is silent. What do I check?**

Four things, according to the Phone troubleshooting guide in the Zoom Plugin, a partner-built Claude plugin in the anthropics/knowledge-work-plugins repository. First, confirm that the iframe is loaded from `https://applications.zoom.us`. Second, make sure your code respects the `onZoomPhoneIframeApiReady` sequence. Third, review your `postMessage` origin checks and verify that they are correct. The fourth check is in configuration instead of code: approved domains need to be configured in the Zoom Phone Smart Embed app settings. These are the checks the guide lists for a Smart Embed listener that gets nothing.